On Monday morning, three developers tell Beatriz that their coding sessions have been waiting in line without starting, even though all of her machines are online.

Beatriz runs a Claude Code self-hosted environment, which executes cloud sessions on runners inside her company's network and is in public beta on Team and Enterprise plans. A runner can be locked to a single owner, and sessions may stay queued when every online runner is locked to a different owner. Each runner's `claude_code_self_hosted_runner_locked_account` metric, or the `locked_account` field of its `[runner:health]` log line, is where she checks the lock.

She has two ways to clear the queue: add replicas, or wait for an existing runner to drain and restart. If the environment used on-demand runners, she would check the orchestrator instead.